An IDE plugin author wants a small browser pane showing what sits inside the references folder of a workflow served by a Model Context Protocol (MCP) server. So far he has been guessing file names.

The MCP Skills extension (`io.modelcontextprotocol/skills`) has an optional method for this, `resources/directory/read`, which lists a directory's direct children. His client must not call it unless the server declares `directoryRead: true` in its extension settings, and that setting defaults to `false`.

```json
{
  "jsonrpc": "2.0",
  "id": 4,
  "method": "resources/directory/read",
  "params": {
    "uri": "skill://code-review/references"
  }
}
```

The result contains a `resources` array whose items have `uri`, `name` and `mimeType`. Here one item comes back: `skill://code-review/references/checklist.md`, named `checklist.md`, of type `text/markdown`. The example targets protocol revision `2026-07-28` or later and drops the required `_meta` metadata for brevity.